A print shop's ordering assistant submits jobs through `submit_print_job`, a strict tool, over a streamed Claude API response. The developer's shortcut is to fire the job whenever the stream ends and append whatever came back to the conversation history.

Both halves of that shortcut are unsafe for a streamed strict tool call. The call's content block can stay open with its input cut short, and this happens even with fine-grained tool streaming (`eager_input_streaming` set to `true`) turned on. A truncated input could send an incomplete job to the printer.

Two rules apply. First, check the response's stop reason, the value that says why the response ended, and run the tool only when it is `tool_use`. Second, do not send an open block back in the next request, so the history code must leave such a block out.